The clinical-trial-protocol skill in Anthropic's anthropics/healthcare repository lists ten criteria for discontinuing a study intervention in protocol subsection 7.1. They are disease progression per protocol-defined criteria; unacceptable toxicity; intercurrent illness that prevents safe continuation; an investigator decision on a safety concern; a participant decision to withdraw consent for the intervention while agreeing to follow-up; a major protocol deviation; pregnancy; persistent non-compliance; death; and a sponsor decision, made when the study is terminated or the intervention is deemed unsafe.